`permissions.blockReadsOutsideWorkingDirectories` (Claude Code v2.1.257 or later) makes Claude's file tools refuse reads outside the working directories, but it exempts the files that Claude Code itself needs. Those stay readable while the block is on. Examples are your skills, plugins, rules, agents and commands, along with the `CLAUDE.md` memory file under `~/.claude/`.